A designed deck that lands in the user's own workspace and follows their Brand Kit is the result promised by one presentation connector in the Claude marketplace. To get it, the user describes in the chat what they need. The claim comes from the listing for Beautiful.ai MCP, the Beautiful.ai connector that builds and edits presentations.